Which hosts Claude Code's browser sign-in needs depends on how a Claude Enterprise organization authenticates, so administrators setting up the HIPAA configuration should check each case. Browser sign-in in general calls for `challenges.cloudflare.com`, `captcha.claudeusercontent.com`, `hcaptcha.com`, `*.hcaptcha.com`, and `assets-proxy.anthropic.com`. Single sign-on adds `api.workos.com` and `sso.claude.com`. One more host is conditional on the identity provider: if its single sign-on settings use `auth.workos.com`, that host has to be allowed too. Even this list may fall short, because further hosts can be involved in browser sign-in.